When a company moved its internal ticketing MCP server to a new hostname, the systems administrator left a forwarding rule at the old address so that nothing else had to change. After a Claude Desktop update, the connection shows a configuration error.

The forwarding rule is the problem. Claude Desktop v2.9939.2, released 2026-09-24, changed managed MCP server connections in third-party (3P) deployments to no longer follow HTTP redirects. A server whose URL redirects now reports a configuration error. This covers servers listed in `managedMcpServers` and MCP servers that come from organization plugins. He fixes it by giving the server's final address: he replaces the old URL with the new hostname in `managedMcpServers`, and does the same in any organization plugin that still points at the old one.